Putting chat, dictation and camera buttons for Claude on an iPhone Home Screen begins with a long press on an empty area or an existing widget, held until the apps jiggle. Edit is in the upper-left corner, and tapping it leads to Add Widget. After searching for Claude and selecting it, the user taps Add Widget again and finishes with Done. The result is the Claude widget from Claude for iOS, which requires iOS 18 or later and whose interactions are counted toward the usage limit.